A travel booking agent sends 40 tools in each request, and each tool has many optional parameters, nested passenger objects and fields that accept several types. The request is rejected as too complex. The developer is puzzled, since 40 is well short of the explicit limit of 256 tools with `strict: true`. (Some limits differ on Claude 5.5 and earlier models.)

The Claude API compiles the JSON schemas used by structured outputs and strict tool use, and more complex schemas take longer to compile. To guard against excessive compilation times, it also sets internal limits on the compiled size. Optional parameters, union types, nested objects and the tool count interact, and together they can make the compiled result disproportionately large. A request can therefore meet the explicit limit and still exceed the internal ones.

The remedy is to reduce the complexity of the schemas in the request.